Lab-equipment manuals are condensed by a Python tool whose Claude traffic crosses a university proxy. The proxy reads only `X-Api-Key` and is not the developer's to change. She needs the key in that header on every attempt, retried calls included.

Version 2.0.0 of the `anthropic` package (API version `2026-10-21`) sends the key as `Authorization: Bearer <key>`. An `auth` function on the HTTP client moves it back, and it runs on every request the client sends, including retries:

```python
import httpx2
from anthropic import Anthropic, DefaultHttpxClient


def send_x_api_key(request: httpx2.Request) -> httpx2.Request:
    if request.headers.get("Authorization") == f"Bearer {api_key}":
        del request.headers["Authorization"]
        request.headers["X-Api-Key"] = api_key
    return request


client = Anthropic(api_key=api_key, http_client=DefaultHttpxClient(auth=send_x_api_key))
```

The function takes an `httpx2.Request` and returns it, swapping headers only when `Authorization` equals `Bearer {api_key}`. For `AsyncAnthropic`, pass the same function as `http_client=DefaultAsyncHttpxClient(auth=send_x_api_key)`.